Halfway through editing an episode, users of a podcast show-notes tool on Claude Haiku 5.5 see their chat stop with an error. The app stamps the current time into the system prompt on every request, and the developer expected the Claude API to skip any old reasoning that no longer fit.

Skipping is not the default. Claude Haiku 5.5 has preserved thinking: each `thinking` block's `signature` records the `system` prompt, the `tools` and the earlier messages that produced it. When a replayed block no longer matches and the API enforces the check, the request fails with a 400 error. The API drops the block only if the developer opts in with `drop_block`, which loses that reasoning silently. Here the repair is to remove the per-request timestamp from the system prompt, so that nothing already sent changes between requests.